When a script manages Claude Code plugins and finds no JSON result line along with exit code `1`, it should look at stderr, because that is how a usage error such as an invalid `--scope` is reported. In other cases one parser can handle installing, uninstalling, updating, enabling and disabling, since all five share one result object and each adds its own fields. The shared format comes from `claude plugin install --json`, and the `--json` option on `claude plugin uninstall`, `update`, `enable` and `disable` follows it.